A pub quiz app written in C# keeps a hand-made list of string constants for the kinds of content Claude can return, because in v12 of the `Anthropic` package a union's `Type` was a `JsonElement`. A union is a class that stands for one of several variants, and its discriminator property says which variant it holds.

The Anthropic C# SDK v13, for API version `2026-10-21`, makes that list unnecessary. Properties such as `ContentBlock.Type` and `RawMessageStreamEvent.Type` are now `ApiEnum<string, T>`, where `T` is a new enum with one member for each variant, such as `ContentBlockType`. A few unions are told apart by `Name` or `Command` instead, for example `BetaMemoryTool20250818Command.Command`, and those properties changed the same way.

There is one exception to keep in mind: the `Type` of a variant class, such as `TextBlock.Type`, is still a `JsonElement`.